Memory stores in Managed Agents depend on the environment type when the service is Claude Platform on AWS. A session on a self-hosted environment cannot attach one, and the attempt is rejected when the session is created. A session on a cloud environment attaches memory stores as usual. The restriction is among the three Managed Agents differences between Claude Platform on AWS and the first-party Claude API.